**Q: Our Data and privacy page says "Cloud features aren't available yet" on the Unified HIPAA configuration row, with no end time. We applied it this morning. Did something fail?**

That message appears when your Claude Enterprise organization has Zero Data Retention for Claude Code. After the unified HIPAA configuration is applied, Anthropic turns Zero Data Retention off automatically, usually about an hour later. Until that happens, cloud sessions, cloud scheduled tasks, and Remote Control stay unavailable, and the row shows **Cloud features aren't available yet** in place of the time when the waiting period ends. Begin turning features on once the message disappears. If it's still there a day after you applied the configuration, contact your Anthropic account team.